Ping Identity covers both ID-JAG roles of MCP Enterprise-Managed Authorization in PingFederate 13.1 and later, with each role listed as Available. ID-JAG stands for Identity Assertion JWT Authorization Grant, the token an MCP client exchanges for an access token. PingFederate uses a different connection type for each direction. It issues ID-JAGs through token exchange on an SP connection, and it accepts them on an OAuth assertion grant IdP connection.